**Quantities in a quote request (supplier-quote-request skill)**

According to the bid-comparability reference of Claude for Manufacturing's supplier-quote-request skill, the quantities in a quote request come from three places: historical usage over a stated window, taken from the ERP (enterprise resource planning system); open demand currently on the books; and forecast or estimated annual usage, clearly labelled as a forecast. The reference notes that suppliers price 100 a year very differently from 10,000 a year, and that a quantity lacking volume context gets priced defensively, at the plant's expense.